**What makes an MCP server fail a request's headers**

Leaving out `Mcp-Method`, sending an `Mcp-Name` that contradicts the body, supplying Base64 that will not decode, and putting prohibited characters in a header value each cause header validation to fail on an MCP Streamable HTTP request. The server then responds with `400 Bad Request` and JSON-RPC error `-32001`. These cases (a missing required standard header, a mismatch, an undecodable value, invalid characters) are the four validation failure conditions listed in SEP-2243, a Model Context Protocol proposal created 2026-02-04. Being Final, it omits any protocol changes made afterward.